**Q: We run Claude Sonnet 4.6, 5 and 5.5 side by side. If a request leaves effort out, do they land on different levels?**

All three land on `high`. Effort, set through `output_config.effort` in the Messages API, controls how many tokens a response uses. Claude Sonnet 5.5 defaults to `high` on the Claude API, Claude Sonnet 5 defaults to `high` on the Claude API and Claude Code, and Claude Sonnet 4.6 defaults to `high` too. Sonnet 4.6 needs extra attention, because its recommended level is `medium`, not the default. Set it explicitly to avoid unexpected latency, as in this Python call:

```python
client = anthropic.Anthropic()

response = client.messages.create(
    model="claude-sonnet-4-6",
    max_tokens=4096,
    messages=[{"role": "user", "content": "Write a function that merges two sorted lists"}],
    output_config={"effort": "medium"},
)
```